An agent that maintains a weather-station data pipeline shows two faces. Asked to track down a subtle unit-conversion error, it checked its own work carefully and delivered a rigorous answer. Asked to rename one column, it read through many unrelated files and weighed alternatives first. The developer runs every job on Claude Fable 5 with the same high setting.

Both behaviors come from effort, the primary control for trading intelligence, latency, and cost on Claude Fable 5. Higher effort often brings excellent verification behavior, sophisticated reasoning, and the most rigorous output. On routine work, the same higher effort can lead Claude Fable 5 to collect context and deliberate past what the task calls for.

The fix is to choose a level per job. The conversion bug justifies `high`, or `xhigh` if it is among the most capability-sensitive work. The column rename is routine and fits `medium` or `low`.